**The `PREROUTING` and `INPUT` DROP rules on Claude Managed Agents sandbox nodes**

Two firewall rules, installed at boot for both `iptables` and `ip6tables`, shield a Kubernetes node from the Claude Managed Agents sandbox pods it runs:

```sh
for tables in iptables ip6tables; do
  $tables -w -t mangle -I PREROUTING 1 -i eni+ -m addrtype --dst-type LOCAL -m conntrack --ctstate NEW -j DROP
  $tables -w -I INPUT 1 -i eni+ -m conntrack --ctstate NEW -j DROP
done
```

The mangle `PREROUTING` rule drops each connection a pod opens to an address its node holds, including the node ports of NodePort and LoadBalancer Services. The `INPUT` rule drops each connection that ends at the node once kube-proxy has rewritten its destination. The node's own probes of its pods pass both rules untouched. `eni+` is the pod interface prefix under the AWS VPC CNI.